**Replying to Claude's questions in Slack**

When Claude asks a question in Slack and none of the offered choices fits, selecting Other leads Claude to ask what you want instead. When one does fit, picking it gives your answer. This applies to some questions only, and it came with the Claude Code 2.1.359 release (January 5, 2027) as Claude Tag's answer buttons.